An agent in Claude Managed Agents that works on Word documents, spreadsheets, slide decks or PDFs can draw on skills that Anthropic has already built. Each is referenced by its plain name: `"docx"`, `"xlsx"`, `"pptx"` or `"pdf"`. A TypeScript agent definition that wants the Word skill includes this in its `skills` array:

```ts
{ type: "anthropic", skill_id: "docx" }
```

The name goes in `skill_id`, and the value that identifies the entry as a pre-built skill is `type: "anthropic"`.